Once a `DocumentBlockParam` has been built for a PDF, one step remains before the Claude Java SDK can include it in a request: turning it into a general content block. A question about the PDF needs the same conversion from `TextBlockParam`. The two wrappers are `ContentBlockParam.ofDocument()` and `ContentBlockParam.ofText()`, and the resulting list is supplied to `.addUserMessageOfContentBlockParams(...)` on the request builder.

```java
List<ContentBlockParam> blocks = List.of(
    ContentBlockParam.ofDocument(doc),
    ContentBlockParam.ofText(
        TextBlockParam.builder().text("List the key dates").build()));

MessageCreateParams params = MessageCreateParams.builder()
    .model("claude-opus-5-6")
    .maxTokens(16000L)
    .addUserMessageOfContentBlockParams(blocks)
    .build();
```